**Q: My Managed Agents lead runs on `claude-opus-5-6`. Can some agents in its workflow run use `claude-haiku-5-5` instead?**

Yes, if you create them as agents first. A workflow run, the background execution of a multi-agent program that your agent writes, can use inline agents that the workflow defines, predefined agents that you list in `workflows.predefined_agents`, or both. With nothing listed, the workflow defines them all. Inline agents use the model of the agent that the session runs, here `claude-opus-5-6`. Listing an agent is how another model gets in (Python SDK):

```python
reader = client.beta.agents.create(name="reader", model="claude-haiku-5-5")

lead = client.beta.agents.create(
    name="lead",
    model="claude-opus-5-6",
    multiagent={
        "type": "multiagent_20261001",
        "workflows": {
            "type": "enabled",
            "predefined_agents": [{"type": "agent", "id": reader.id}],
        },
    },
)
```

Claude Managed Agents is in beta, and this `multiagent` type isn't available on Amazon Bedrock.